A member reports a stolen phone, and nobody in the Claude Enterprise organization has created an Enterprise Admin API key. The sign-out can still go ahead without any API call. After the person is signed out or disabled at the identity provider, an owner opens claude.ai organization settings, goes to the Members page and uses **Sign out everywhere** on that member, which replaces the lookup by email and the beta sign-out request. One account is out of its reach: the owner's own. Owners end their own sessions through their claude.ai account settings.